Email is the primary identifier that Claude uses to match a single sign-on (SSO) login to a provisioned seat, and the match must be an exact string match. In Google Workspace, SCIM auto-provisioning, which provisions a person's seat, and SAML SSO, which handles their login, can send different email values, especially when people have email aliases. When the two values differ, Claude cannot connect the login to the seat, and access is blocked. This affects Claude Enterprise plans and Console organizations that use SCIM provisioning.